**Reviewing a teammate's pull request for our Claude Fable 5.2 harness. It mutates the `messages` list in a few places. Which mutations are acceptable?**

Approve the appends and question everything else. On Claude Fable 5.2, altering an earlier message makes the thinking blocks after it invalid, and the Messages API rejects the request by default. A history that only grows at the end loses no thinking and keeps the cache hit rate high.

If the mutations exist to make the history shorter, two mechanisms do that without the invalid-thinking error. One is context editing. The other is compaction, provided no earlier turns are kept after the summary. Ask your teammate to move the trimming to one of those and leave the rest append-only.